**Do the fixed team and the subagent setup in the Claude Cookbook's async multi-agent orchestration recipe use different communication tools?**

They share the same pair. Every agent in both patterns, the fixed N-agent team and the dynamically spawned async subagents, gets `send_message` for reaching other agents and `wait_for_message` for blocking until someone writes to it. The Python code groups the two tool definitions in one list:

```python
BASE_TOOLS = [SEND_MESSAGE, WAIT_FOR_MESSAGE]
```

`SEND_MESSAGE` and `WAIT_FOR_MESSAGE` are the dictionaries that define those tools. The recipe's agent loop, `run_agent`, falls back to this list with `tools = tools or BASE_TOOLS` whenever you don't pass a tool list of your own.